**Two deadlines for escalating something that is not found**

One day is the limit for a single event's inclusion proof to stay unavailable. A few days, counted from the first Access Transparency event on your Activity Feed, is the limit for the beta transparency log's endpoints to stay unavailable, whether or not that event has a `transparency_log_leaf_index`. Earlier than that, a proof may briefly trail its event until a covering checkpoint is published, and no log exists before the first event (`axt-verify` exits `3`). The response in each case is `404`.